**After an automatic spend limit bump ends, what does the person fall back to? I'd like to show that in our admin tool.**

Look at `auto_raise.reverts_to` in the rows from the Claude API's List Effective Spend Limits endpoint (Claude Enterprise organizations only). It has two variants, distinguished by `type`.

Type `amount` means the member already had a per-user limit before the raise. The revert restores that earlier figure, given in the minor unit of the limit's `currency`:

```json
{
  "amount": "50000",
  "type": "amount"
}
```

Type `inherited` means the member had no per-user limit for that period before the raise. In that case the revert removes the raised limit altogether, and any inherited limit applies again. This variant has only the `type` field and carries no amount.